**Is there an easy way to hook Claude on my computer up to my files and iMessage without a lot of setup?**

Yes, use desktop extensions in Claude Desktop. These are installable packages, similar to browser extensions, and each is a local MCP server for Claude Desktop. With one click they connect Claude to local files, calendars, emails, and messaging apps. A curated directory of verified extensions inside the app includes filesystem access and iMessage.

Extensions use code signing, encrypted storage for sensitive data like API keys, and enterprise policy controls. To browse them, go to Settings > Desktop app and select "Manage" next to Extensions. In the older Settings layout, the path is Settings > Extensions.